**Q: There's an XML error sitting in the output of the Claude Cookbook's RAG evaluation. I assumed that kills the whole run. Did it?**

It didn't stop the run. The recorded end-to-end evaluation in "Retrieval augmented generation" (published July 2, 2024) logged this line on one question, as the progress bar reached 70 of 100:

```
ERROR:root:XML parsing error: mismatched tag: line 3, column 601
```

The evaluation then carried on. It printed `Processed 70/100 questions. Current Accuracy: 0.8000` and moved to question 71 and the remaining questions. That run used Claude 3 Haiku to generate answers and Claude 3.5 Sonnet as the judge, whose verdicts were written in XML-style tags such as `<explanation>` and `<is_correct>`.